An Owner at a publishing company keeps adding one website after another to a list so that Claude can check links for the editorial Slack channel. Every new article cites hosts that aren't listed yet.

Claude Tag, Claude working in Slack on Team and Enterprise plans, supports allow-all egress for this case. A domain entry in an access bundle (the set of connections, repositories, domains and plugins attached to a place) normally names one host. Allow-all egress is a `*` domain entry with its ports listed, such as 443. It lets any host through on those ports, with no credential attached, for the methods the entry allows. A domain entry allows only read requests until its methods are changed. Check the bundle's `Where it applies` list before editing a shared bundle. On Enterprise, a Claude Tag admin can make this edit, but a channel manager can't edit domains.